**If Claude can read all the code, why would a threat model still need a human interview? Surely the code shows how bad the bugs are.**

Code shows only part of it. In the sample run of the Claude Cookbook vulnerability detection agent (April 22, 2026, Python Claude Agent SDK), `claude-opus-4-7` read the C sample `canary.c` and produced a bootstrap draft, the first threat model built from code alone. That draft noted that such modeling can enumerate bug classes and entry points, but cannot tell who supplies `argv[1]`, the input file path, in production. It said this unknown determines whether the bugs are local problems or remote code execution primitives.

The recipe's second turn fills this gap: the application owner answers the open questions, and the agent updates likelihood and impact accordingly.